The PR Review Toolkit plugin, found in Anthropic's `claude-plugins-official` repository, contains six pull request review agents. In the order its README lists them, they are:

1. `comment-analyzer`
2. `pr-test-analyzer`
3. `silent-failure-hunter`
4. `type-design-analyzer`
5. `code-reviewer`
6. `code-simplifier`

Each has its own focus, namely comments, test coverage, error handling, type design, general code review and simplification, in that same order.